When a finance team asks which cost center each claude.ai project's spend belongs to, a Claude Enterprise organization can answer with its existing codes. It labels each project, for instance with `cost_code` set to `CC-4410`, and reports then break usage and cost down by that label. These labels are called project tags. They are in beta, and internal systems can apply them by calling the Admin API.